**What is Claude Cowork, and who uses it in life sciences?**

Claude Cowork is a desktop application that runs in the Claude desktop app. In it, Claude works across local files and connected systems to complete multi-step document projects. Anthropic's Claude Science product guide names Benchling, Veeva, Microsoft 365 and PubMed among those connected systems. For life sciences organizations, the guide lists four groups as the primary users of Claude Cowork: medical writing, clinical operations, regulatory and medical affairs. It describes the product as best for cross-app study and document work that touches files and multiple systems.